**Do retrieved snippets need their own message or parameter?**

*Building retrieval for a support bot in .NET. I assumed search results get a separate slot on the request, apart from the user's question.*

They share the user message's content. In the Claude API C# SDK, add a `SearchResultBlockParam` to the same `List<ContentBlockParam>` that holds the other blocks. Set `Source`, `Title` and `Content`, then enable `Citations` so that Claude can cite the result:

```csharp
Content = new List<ContentBlockParam>
{
    new SearchResultBlockParam
    {
        Source = "https://docs.example.com/api",
        Title = "API Reference",
        Content = [new() { Text = "Rate limit: 1000 requests per hour." }],
        Citations = new() { Enabled = true },
    },
    new TextBlockParam { Text = "How many requests can I make per hour?" },
},
```

The inner `Content` uses `[...]`, while the message's outer `Content` needs the explicit list to avoid error CS9174.